**Q: First time using Google Cloud here. I want to call Claude models through Vertex AI, and I gather I have to log in somehow before that works. Is there a command for it?**

Yes. Authenticate with GCP (Google Cloud Platform) before you access Claude models on Vertex AI by running this command:

```bash
gcloud auth application-default login
```

That instruction appears in an evaluation answer in the Claude Cookbook "Retrieval augmented generation" guide, published July 2, 2024. The reference answer and the answer generated by the guide's RAG pipeline both named this same command, and the generated one added that the authentication is needed in order to access resources. The order matters: run the login first, then access the Claude models on Vertex AI.